`create_file_with_content`, the Zoom Docs MCP tool for creating a document, returns two fields on success according to the Zoom plugin's zoom-mcp skill, which lists them under "Verified Result Shape". Clients can be expected to expose at least the created file ID, and in practice often a direct Docs link. The skill adds a caution: "Always parse the actual response you receive from the MCP client."

```text
file_id
file_link
```